**Q: Research read fails during /pre-meeting in the Claude for Financial Advisors plugin. Then what?**

Claude dispatches it one more time. The pre-meeting skill calls for a retry when the dispatch to the `claude-for-financial-advisors:research-read` subagent errors, is refused at the concurrent-subagent limit, hasn't come back, or returns `CANNOT CALL`. If wrong tool names caused the failure, Claude corrects them for the retry. After a second failure, the research block is left out of the prep doc and Claude explains why in chat. The skill's general practice is to finish a failed read inline, but research is the exception: Claude never reads the research platform itself.